Capability and trust should come before complex scientific decision support, so a life sciences organization adopting AI does well to start with applications that carry lower risk and high value. The "move fast and break things" attitude that some industries accept does not fit this field, which calls for a measured path. That is Anthropic's argument in Step 2 of its Enterprise AI Transformation Guide for Life Sciences.